"All the examples are source code, and I have training manuals," says Beatriz, who builds learning tools for a vocational college. Her search returns paragraphs such as "repeat the step above" that mean little without their chapter.

The methods still apply. The Claude Cookbook guide "Enhancing RAG with contextual retrieval" (September 13, 2024) uses 9 codebases for its demonstration, but it states that the techniques also work for other data, including internal company knowledge bases, financial and legal content, and educational content. There are three of them. Contextual Embeddings add relevant context to each chunk before embedding. Contextual BM25 uses that same context in keyword search. Reranking rescores a larger candidate set to choose the final results.

Beatriz can chunk her manuals and begin with Contextual Embeddings. The guide's Pass@k scores came from its codebase queries, so she should measure with her own questions.